The plugin list sync in Claude Desktop is how members of a Claude for Government organization get the plugin list that their administrators manage on the **Plugins** card. Claude Desktop syncs the organization's list at two kinds of moments: when the app starts, and periodically while it is running. Because the app does this by itself, administrators do not need to push anything out to members.